A network administrator may notice `HEAD` requests going from a device to the model inference host without any API key, token, or conversation content. Claude Desktop on third-party (3P) produces them after a local Code session has lost its connection to that host. An answer from the host triggers the next step, which is limited to three attempts: Claude Desktop sends **Try again** in the affected Code session.